**A whole department can't get in**

Support tickets pile up for Renée at an architecture firm: nobody on a newly added email domain can sign in. Earlier she made company sign-in mandatory for that domain, intending to finish the rest after lunch.

The cause is the Require SSO setting in Claude centralized management. **Require SSO for Claude** and **Require SSO for Console** are turned on for each domain as needed. A domain that requires single sign-on (SSO) but has no identity provider, meaning no SSO application to sign in through, blocks its users from signing in.

Renée fixes it on the **Domains** page by selecting the pencil icon in the **SSO sign-in at** column, choosing an identity provider and selecting "Save". These steps are part of setting up multiple identity providers, a beta feature for parent organizations enrolled in centralized management, on Enterprise plans and Claude Platform.